**How the email-agent demo stores and draws UI state**

The email-agent demo in the anthropics/claude-agent-sdk-demos repository includes a UI State and Components System. With it, a developer builds persistent, interactive UI components that display and manipulate structured data inside the email agent.

The system rests on one division of labor. State management covers the data, and rendering covers its presentation. Actions and listeners are the code that updates state. Components are the code that visualizes it.

The frontend is written in React and has two named parts, the Component Renderer and the Component Registry. A WebSocket connection links the frontend to the backend. On the backend side, that connection ends at the WebSocketHandler, which broadcasts state updates and components.

Behind the WebSocketHandler are two managers with separate duties:

- The **UIStateManager** is responsible for template discovery, hot reload and database operations. A template here is a UI state template, the definition of a piece of state's data structure and initial value.
- The **ComponentManager** is responsible for managing component instances.

The lowest layer is the DatabaseManager, which provides persistent storage in SQLite. This is where UI state is kept.

Read from the bottom up, the layers form a chain. SQLite holds the data through the DatabaseManager, the UIStateManager performs the database operations, the WebSocketHandler broadcasts updates, and the React frontend draws the result. A developer who wants to change what the data contains works in actions or listeners. A developer who wants to change how it looks works in a React component.